The Model Context Protocol, abbreviated MCP, is what lets Claude Code reach external services and tools. The connection runs through MCP servers, each of which provides specific tools, resources or integrations. With MCP, a Claude Code user is not confined to Claude's built-in capabilities, because connecting a suitable server adds custom functionality to what Claude can work with.